Claude Haiku 5.5 has a default effort level of `medium`. Effort is one of the Claude Platform's tradeoff levers, the controls that exchange cost for intelligence, and it can be chosen for each request. Anthropic's compaction trigger measurement on Claude Haiku 5.5, run on the Messages API with adaptive thinking, used this default effort of `medium`.